**Q: Am I right that the `wait` action in the Claude Messages API's computer toolset takes milliseconds, so 2000 would be a two-second pause?**

That is mistaken. The `duration` field is measured in seconds, and its maximum is 300, which is five minutes. A value of 2000 is over that maximum. The `wait` action, whose input type is `ComputerWaitInput`, waits for the specified duration, and `duration` is a number. A two-second pause has this input:

```json
{ "duration": 2 }
```

The input belongs to a `tool_use` block with `name: "wait"` and `toolset_name: "computer"`, typed `ComputerWaitToolUseBlock`.